**A digest match is not a security boundary**

A digest match under SEP-2640, the MCP Skills Extension proposal created 2026-04-23 (status Final), shows that a skill file agrees with the SHA-256 hash in the skill's listing and nothing more. Digests are unsigned, and the server that supplies the content also supplies them. Agreement therefore proves consistency, not that either side is trustworthy. An intermediary on the path, such as a gateway, can rewrite listing and content together. Hosts MUST NOT treat a match as a security boundary.